**Standalone versus supercharged: the Zoom Plugin for Claude compared by mode**

The partner-built Zoom Plugin for Claude separates what it can do alone from what its connectors add. A connector here is one of the Zoom MCP (Model Context Protocol) servers defined in the plugin's `.mcp.json`.

| | Standalone | Supercharged |
|---|---|---|
| What Claude uses | The Zoom skills and reference material bundled with the plugin | The same material, plus the bundled Zoom MCP servers |
| Live tool access | Not part of this mode | Available through the MCP servers |

Work that needs no connector:

- The plugin chooses the right Zoom surface for a new integration and compares Meeting SDK vs Video SDK vs Zoom Apps vs REST API.
- It plans implementations involving SDKs, the REST API, webhooks, OAuth, and MCP.
- It debugs architecture, auth, event-delivery, and integration mistakes.
- It uses the Zoom reference library in `skills/`.

Capabilities that connectors add:

- MCP tools can be discovered and executed live against Zoom-hosted MCP servers.
- Meeting-search, recording-resource, and document workflows become real workflows.
- Whiteboard-specific tools become accessible when applicable.

A developer deciding between the Meeting SDK and the Video SDK therefore needs only standalone mode, while one who wants Claude to run a real meeting search needs a connector.

The plugin's CONNECTORS.md file gives two rules for the boundary between the modes. If a command or skill mentions connectors and none are connected, work should continue in standalone mode with the reference docs. Anyone unsure which connector is relevant should begin with `/setup-zoom-mcp`.